**I've split my Agent Skill into several Markdown files. I assumed that once the Skill fires, Claude pulls in the whole folder. Is that right?**

That assumption is mistaken. Triggering a Skill loads `SKILL.md`, its main instruction file, and Claude opens the files it references only if the task calls for them.

Take a custom `pdf-processing` Skill that bundles a form-filling guide, `FORMS.md`. When the request is to extract a PDF's text and summarize it, no form is involved, so Claude leaves `FORMS.md` unread. When a user instead asks Claude to fill out a PDF form with a PDF Skill equipped, Claude reads the main file first and then follows its reference to the forms guide:

```bash
cat /mnt/skills/pdf/SKILL.md
cat /mnt/skills/pdf/forms.md
```

Files that are never opened consume no tokens.